Finding the reason a Claude Managed Agents (beta) session went idle means fetching just one idle event, in descending order, from the session's event list. Three settings do that:

| Setting | Value | curl | CLI | C#, Go |
| --- | --- | --- | --- | --- |
| `types` | `session.status_idle` | `types[]` | `--type` | `Types` |
| `order` | `desc` | `order` | `--order` | `Order` |
| `limit` | `1` | `limit` | `--max-items` | `Limit` |

The filter value is the event name, `session.status_idle`, and not the webhook name `session.status_idled`.